**Q: I assumed `mcp-server-dev` was just one big skill that does everything. Is that right?**

No, Anthropic's `mcp-server-dev` plugin is split into three skills: `build-mcp-server`, `build-mcp-app` and `build-mcpb`. They are designed to compose, so that together they form a full build path for an MCP server. The first, `build-mcp-server`, is where the work starts, and it routes to a specialized skill when the project calls for one. The second, `build-mcp-app`, handles interactive UI widgets shown inline in chat. The third, `build-mcpb`, packages a local stdio server together with its runtime. All three belong to the same plugin in the `anthropics/claude-plugins-official` repository.